Courtroom5's listing in the Claude marketplace names the people for whom the plugin is built. It cites self-represented homeowners facing foreclosure, employees fired in retaliation and defendants in debt collection lawsuits, then adds "others priced out of legal representation." Self-represented here means appearing in court without an attorney, and the plugin offers these users civil legal guidance.